GC AI, a platform for in-house legal teams, is built on the Claude Platform. Claude powers the intelligence layer within GC AI's proprietary legal workflows. Those workflows bring together company-specific playbooks, institutional knowledge, and a privileged setup made for in-house teams, and they generate research, contract summaries, issue spotting, and draft responses to internal legal questions.